**One organization description for all Claude for Legal plugins**

A legal team that uses several Claude for Legal plugins has one common record of who the organization is. The first plugin the user sets up writes that record, and each of the other plugins reads it. This shared document is called the Company Profile. Its blank form is kept in Anthropic's `claude-for-legal` repository on GitHub, at the path `references/company-profile-template.md`, under a note that it is "Shared by all Claude for Legal plugins."